Noor knows that two Google settings, data retention and data sharing, are switched on for a Claude model in her project, and she wants one command that clears both. Her company supplies a grant-writing helper to arts organizations and is about to turn on Enterprise Frontier Safeguards (EFS) on Google Cloud, which is in beta (Preview). With either setting on, Anthropic can retain the project's requests outside her bucket.

Google's `setPublisherModelConfig` method turns both off for a single model, authenticated with a gcloud access token:

```bash
curl "https://HOST/v1beta1/projects/PROJECT_ID/locations/LOCATION/publishers/anthropic/models/MODEL:setPublisherModelConfig" \
  -H "Authorization: Bearer $(gcloud auth print-access-token)" \
  -H "content-type: application/json" \
  -d '{
    "publisherModelConfig": {
      "claudeFeatureConfig": {"advancedAiEnabled": false},
      "dataSharingEnabledProvider": "MODEL_PROVIDER_UNSPECIFIED"
    },
    "updateMask": "claudeFeatureConfig.advancedAiEnabled,dataSharingEnabledProvider"
  }'
```

`HOST` and `LOCATION` belong to the endpoint concerned, and the command is rerun for every project, model and endpoint where a setting is on. If her organization uses the Cyber Verification Program, she asks her Anthropic account team first.